`claudeProcessWrapper` is a VS Code setting for the Claude Code extension that brings the extension's chat panel under a corporate launcher. The panel otherwise starts outside the launcher configured by `CLAUDE_CODE_PROCESS_WRAPPER`. Set `claudeProcessWrapper` in VS Code's user or remote settings, either to the launcher's path or to a script that adds the launcher's arguments. The setting has further effects beyond wrapping: it also changes other behavior, such as the starting permission mode.